Accepting cookies is one of the tasks requiring affirmative consent that a person can be asked to confirm during computer use. With `computer_toolset_20260801` on the Claude API, all the steps of such a task may arrive in a single response, called a batch action, and be finished within that one turn. An application that asks a human to approve consequential actions therefore makes the check inside its pass over the batch, ahead of executing each `tool_use` block.